The URL field of a Claude Managed Agents webhook endpoint tells Anthropic where to POST state-change notifications. Three constraints apply to it: the scheme has to be HTTPS, the port has to be 443, and the hostname has to be publicly resolvable. A URL that uses plain HTTP or a different port does not meet these constraints.